**Common Room plugin: what do customer success people and leadership get emphasized in their outputs?**

The plugin's `Me` context guide sets a focus for each, based on the Persona that Common Room's `Me` object returns for the currently authenticated user. A CSM (Customer Success Manager) should get outputs centered on health, retention, expansion and champion engagement. A Manager, Director or VP should get outputs about team-level trends, and the guide states explicitly that individual outreach is not the focus for this group: "focus on team-level trends, not individual outreach". Claude is told to use the Persona in this way when deciding how to frame its outputs.